**Q: I'm reconciling token counts on Claude's beta Messages API. My reading is that compaction tokens are missing from the top-level `usage` numbers. Have I got that right?**

You have. The tokens of a `compaction` entry are not included in the top-level `usage` fields. They appear in `usage.iterations`, the per-iteration breakdown typed as `BetaIterationsUsage`, where a `compaction` entry reports the token usage of the compaction operation, meaning the server-side request that summarizes the context being closed. A tally that reads only the top-level fields will therefore leave those tokens out. To see them, pick out the relevant entries by `type`:

```python
iterations = response["usage"]["iterations"]
compactions = [e for e in iterations if e["type"] == "compaction"]
```